**We built our own Claude plugin. How do I get it to everybody in the company?**

On a Team or Enterprise plan, you have two ways to roll out a plugin your organization built, and they reach different people. The first is organization settings on claude.ai. A plugin added there lands on each member's claude.ai account, which is where chat and Cowork use it. The second is Claude Code managed settings, which make Claude Code install the plugin on developers' machines. Start by listing who needs the plugin. People working in chat or Cowork are covered by organization settings, while developers' machines are covered by managed settings. If your audience includes both chat or Cowork users and developers whose Claude Code sessions don't sync from a claude.ai account, use the two together.